**Q: When a Claude API request throws in PHP, my `$response` variable never gets assigned, so I figured the headers are simply lost on failures. True?**

They aren't lost. In the Claude API PHP SDK, the exception carries the response: inside your `catch` block, read the headers from `$e->response`.

That gives you a route for each outcome. For a call that succeeds, go through `->raw`, as in `$client->messages->raw->create([...])`, which returns the HTTP response so that you can call `$response->getHeaderLine('anthropic-ratelimit-requests-remaining')` and then `$response->parse()` for the message. For a call that ends in an error, the assignment is skipped as you noticed, and `$e->response` is the place to look for the headers.